**How many MCP servers should be listed in the official catalog?**

Most of the popular Model Context Protocol (MCP) servers that are publicly available should be published in one official catalog, where clients, sub-registries and end users can discover, evaluate and install them. That catalog is the official MCP Registry, which holds server metadata and does not host server code or binaries. Getting a majority of such servers published there is a success criterion written into the charter of the MCP Registry Working Group.